Before the quarterly review, a finance analyst at a software company is asked how many tokens the organization consumed in Claude over three months, split into meaningful slices instead of one total.

The endpoint for this in the Claude platform's beta organization Analytics API is Get Token Usage By Dimension:

```
GET /v1/organizations/analytics/usage
```

It returns token usage across a date range, broken out by dimension. The date range lets the analyst describe the quarter as a span, and the breakout by dimension supplies the slices. This endpoint reports tokens. If the review also needs money figures, a separate endpoint, `GET /v1/organizations/analytics/cost`, returns cost in USD across a date range, broken out by dimension. The similar-looking path `/v1/organizations/analytics/usage_report` is a different endpoint, Get Token Usage Over Time, and it is marked Legacy.